**New to this. How will I know whether my contacts made it into TRES once the import finishes?**

You get a summary after all the write calls have completed. The tres-import-contacts skill in the TRES Finance plugin for Claude Code reports three things. One is the number of contacts imported successfully, which means the contact's name was set. Another is the number of contacts whose tags were set; tags are written only for rows that have them. Last is the list of failures, if there were any, with the address and the error message given for each one, so you can tell exactly which rows of your file did not go through.